**What exactly goes in keybindings.json to unbind Ctrl+J for Claude Code's chat input? I already have some bindings and don't want to wreck them.**

For the Claude Code VS Code extension (version 2.1.309 or later), this is a complete `~/.claude/keybindings.json` that unbinds `Ctrl+J`:

```json
{
  "bindings": [
    {
      "context": "Chat",
      "bindings": {
        "ctrl+j": null
      }
    }
  ]
}
```

Since your file exists, edit it in place. Find the entry whose `context` field is `Chat` and put the line `"ctrl+j": null` inside its `bindings` object. When no `Chat` entry is present, add one like the example. If `CLAUDE_CONFIG_DIR` is set, the file is in that directory. Finish with **Developer: Reload Window** from the Command Palette.